# Design note: a slow approval queue on top of `claude -p`

**Context.** Our service runs Claude Code non-interactively with `claude -p`. When Claude calls `AskUserQuestion`, a `PreToolUse` hook returns `permissionDecision: "defer"`, which ends the turn and leaves the tool call pending. Reviewers may take days to answer.

**Completion path.** The service reads `deferred_tool_use` from the result, shows the question in the queue UI, and stores the reply. It then runs `claude -p --resume <session-id>` with the same permission host, the component that receives prompts, as in the first run. `PreToolUse` fires again for the same call, and the hook returns `"allow"` with the reply in `updatedInput`. The tool executes and Claude continues.

**How long a question can wait.** Claude Code sets neither a timeout nor a retry limit on a deferred call. The practical ceiling is session retention: the `cleanupPeriodDays` sweep deletes the session from disk, after 30 days by default. The queue should surface questions that approach that age.

**Early resumes.** A worker may resume before a reviewer has replied, and the hook simply returns `"defer"` again. Such resumes must carry no prompt. With a prompt attached, Claude would answer it without the tool's result and would not run the call. The rule holds until the hook returns `"allow"` or `"deny"`.

**Permission mode.** We store each session's launch flags and replay them. Apart from plan mode, a `-p` resume restores no stored permission mode and starts in whichever mode a new `claude -p` run would use, so `--permission-mode` or `--dangerously-skip-permissions` has to be passed again. Resuming in plan mode needs `--permission-prompt-tool` together with `--resume` so that Claude Code can present the plan for approval, which requires Claude Code v2.1.246 or later.